**`client.organization.pluginMarketplaces`: retrieve, update and list**

`client.organization.pluginMarketplaces` gives Anthropic TypeScript SDK code access to an organization's plugin marketplaces. `retrieve(marketplaceID, { ...params })` calls GET /v1/organizations/plugin_marketplaces/{marketplace_id}, and `update(marketplaceID, { ...params })` calls POST on that path; both return a `PluginMarketplace`. `list({ ...params })` calls GET /v1/organizations/plugin_marketplaces and returns a `PluginMarketplacesPageCursor`. The SDK lists no create or delete method for plugin marketplaces.

```ts
await client.organization.pluginMarketplaces.retrieve(marketplaceID, { ...params }); // PluginMarketplace
await client.organization.pluginMarketplaces.update(marketplaceID, { ...params });   // PluginMarketplace
await client.organization.pluginMarketplaces.list({ ...params });                    // PluginMarketplacesPageCursor
```